"Claude on Google Cloud: Monitoring and Securing Agents at Scale," the webinar from Anthropic and Google Cloud, includes identity and policy among its learning topics. Viewers learn how to give each agent a scoped identity and how to enforce policies both per agent and per user. Three components are named for this work: Agent Identity, Cloud IAM, and Agent Gateway.